**Will Claude click and type on its own in the Computer Toolset Quickstart, or do I get a chance to approve things?**

You approve them when you use `run`. In the Computer Toolset Quickstart from anthropics/claude-quickstarts, `run.py` and `run.ts` show you the call before each action other than a screenshot, and they carry it out only if you answer `y`. Screenshots go through without asking. The mechanism is the computer toolset's `confirm` option. The companion `exercise` script, which sends calls to the VNC server without a model, uses the same option differently: it passes a `confirm` that approves every call, so it never stops to ask.